Human Review, in full Anthropic Human Review, means that a team at Anthropic reviews what safety monitoring finds. A Claude Platform workspace loses it as soon as Enterprise Frontier Safeguards (EFS) is turned on there, and this holds equally for a brand-new workspace and for one that already existed. The change reaches past that workspace: with Human Review off, the whole organization's Claude Code data sharing in the Development Partner Program comes to an end.